**Your learning: where Claude Academy badges are kept**

Your learning, a page at academy.claude.com, lists every completion badge a learner has earned in Claude Academy. Opening a badge there presents two options for taking it elsewhere. Download PDF saves a copy, and Add to LinkedIn puts the badge on the learner's profile. Support doesn't need to be contacted, since any badge that has been earned is already on the page.